**What does the Alteryx plugin for Claude actually do? I saw it in the marketplace and I'm not sure who it's for.**

The Alteryx plugin's listing in the Claude plugin marketplace on claude.com names three jobs. It finds Alteryx assets, it answers business questions with Alteryx Auto Insights, and it builds and runs workflows. The listing gives the purpose of that workflow work as "governed, repeatable business analysis."

Each job lines up with one of the plugin's skills. Finding assets is covered by alteryx-asset-discovery, business questions by alteryx-insights, and building and running workflows by alteryx-designer. Someone who already keeps workflows or data in Alteryx would recognize all three tasks: locating what exists, asking questions of business data, and producing an analysis that can be repeated.